Confirming that an Activity Feed event matches what Anthropic's Access Transparency log committed can involve several candidate hashes, because an event with no optional field is rebuilt under every leaf version. Each candidate entry is hashed and carried, from the event's index, up to the checkpoint's root hash. One match is enough for success. Zero matches show that the served event differs from the committed one. The path used for this climb comes from the event's inclusion proof, fetched through the Compliance API while the log is in beta.